An application that logs advisor messages from a Claude Managed Agents (beta) session may record nothing but `[{"type": "redacted"}]` where it expected guidance text. The agent has still read the advice, server-side; only the client's view is withheld. This is the normal behavior of a redacted advisor, and the default advisor choice for Managed Agents, Claude Opus 5.6 (`claude-opus-5-6`), is one of them.